**Claude sent back a response with no content. Should my async tool loop stop?**

*I assumed an empty reply was fatal, or that I had to store it anyway to keep the turns in order.*

Neither is needed. In an async tool loop on the Claude Messages API, where slow tools run in the background and report later, leave a response with no content blocks out of `messages` and let the loop continue. Nothing from Claude then follows your last `user` message of tool results, so the next results merge into that message, and a newer result of a call replaces the older one.

The same merge applies when the loop stops before storing a response, either after an error or after a response that stopped early. The results that end the running calls then join the previous results message.